**How to prepare for "Move everything" in Claude Design**

The standalone Claude Design site (claude.ai/design) closes on December 14, 2026. On Team and Enterprise plans, an owner of the organization can bring everyone's work into Claude at once with "Move everything." A move can't be undone, so finish these checks before clicking.

1. **Check roles.** On Enterprise plans with custom roles, every project owner's role needs Artifacts. Anyone who owns a design system also needs Design systems in their role, and organizations with the HIPAA-ready configuration must give each project owner's role Design as well. When a role lacks a permission, that person's projects and design systems remain in the standalone version until the role is fixed.
2. **Check membership.** A project keeps its owner if that person still belongs to the organization and their role includes Artifacts. Add back anyone who was removed by mistake, using the same email, before the move. Projects of people who have left usually go to the Primary Owner, and the Primary Owner takes over their design systems.
3. **Turn on Design systems** in Organization settings > Artifacts if design systems should move.
4. **Review Organization-wide sharing.** With it off, work arrives shared only with its owner and the people added by name. With it on, a published design system that isn't private can arrive shared with everyone. Open the Design systems tab of the standalone version in list view and look at the Published column. This sharing behavior doesn't apply under the HIPAA-ready configuration, where projects arrive private to their owner.
5. **Warn people.** Their standalone copies, private ones included, turn read-only, and they can't move several projects at once while the move runs.